# Version checklist: Claude Code features that need a recent release

When one of these Claude Code commands or options is missing, compare your version with the minimum below, then check the other conditions.

| Feature | Minimum version |
|---|---|
| `/workflow-authoring` | v2.1.248 |
| `/whiteboard` | v2.1.323 |
| `/upgrade` printing its URL | v2.1.323 |
| The `classic` argument of `/tui` | v2.1.327 |
| `/tags` | v2.1.345 |

**`/workflow-authoring`** also needs dynamic workflows enabled. The skill loads the reference for writing workflow scripts: script API, resume behavior, quality patterns and worked examples. Claude normally loads it unprompted before writing a script, so run it yourself before hand-editing a saved one.

**`/whiteboard [brief]`** creates a Claude Whiteboards artifact from your brief. The session must have artifacts available and the account must have the Whiteboards template available. If the organization has the template off, the command doesn't appear, and an Owner has to turn it on.

**`/upgrade`** opens the browser page for moving to a higher plan tier. Where no browser can open it, as over SSH, the URL is printed above the sign-in prompt.

**`/tui [classic|fullscreen]`** sets the terminal UI renderer and relaunches into it. `fullscreen` is the flicker-free alt-screen renderer, while `default` or `classic` selects the classic one. Without an argument, the command prints the active renderer.

**`/tags [tag=value ...|clear]`** picks up to five admin-defined tags for the session's usage reports, from a list when run alone. It's available on Enterprise plans, depending on the organization's data and compliance setup, and not in cloud sessions. It requires a claude.ai sign-in, feature-flag fetching, and a tag with predefined values that is **Optional** or **Required** for **Chats and sessions**.